**I assumed anything I ask Claude in the Chrome side panel isn't kept anywhere. Is that right?**

No, that is mistaken for the new side panel. Anthropic announced that the Claude in Chrome side panel is now a Claude Cowork session, and that browser conversations are saved to your history. In Anthropic's words, "What you do there lands in your history." If you ask Claude for an invoice summary in the side panel, for example, that conversation is recorded in your history. Anthropic also says the conversations continue in the Claude apps, so a task begun in a Chrome tab can be picked up later on desktop, on the web, or on mobile.